To have Claude set up the GitLab webhook with no manual work, give the access token the Maintainer role on the marketplace project and add the `api` scope for a legacy token, or Webhook: Create and Delete for a fine-grained one. A token lacking these means adding the webhook yourself, once. That webhook is how pushes to the default branch reach a Claude Team or Enterprise organization's plugin marketplace under the beta GitLab support. The option that relies on it is "Sync automatically," which the marketplace's menu lets you enable or disable after creation.